To avoid waiting on a large clone, a developer at a comic-book reader company keeps one agent session alive all week and feeds it unrelated tasks. A fresh session per ticket would be tidier, but the repository is big and startup time is the worry.

Claude Managed Agents caches repositories that are mounted through `github_repository` resources. Future sessions that use the same repository start faster as a result. The developer lists the repository in `resources` for every new session, as in this TypeScript SDK call:

```ts
const session = await client.beta.sessions.create({
  agent: agent.id,
  environment_id: envId,
  resources: [
    {
      type: 'github_repository',
      url: 'https://github.com/owner/repo',
      authorization_token: process.env.GITHUB_TOKEN,
    },
  ],
});
```

The clone takes place during initialization, before the agent begins executing. The speedup applies to later sessions on a repository that has been used before.